# Design note: an internal inventory of Claude API federation rules

**Purpose.** Our platform team keeps an inventory of workload identity federation rules. In the Claude API (beta), each rule is a `BetaFederationRule`: an authorization rule that ties an external OIDC identity to Anthropic, evaluates match conditions and mints an OAuth access token for the resolved target.

**Fields to store.** The example rule object returned by the Archive Federation Rule endpoint has `type` set to `federation_rule` and an `id` like `fdrl_01SDCCSbTxrXDpWc1phhtcfK`. We group its other top-level fields, apart from the nested `match` and `target` objects, as follows:

| Group | Fields |
|---|---|
| Labels | `name`, `description`, `attributes` |
| Issuer | `issuer_id`, `issuer_name` |
| Token | `oauth_scope`, `token_lifetime_seconds` |
| Workspaces | `applies_to_all_workspaces`, `workspace_id`, `workspace_ids` |
| History | `created_at`, `created_by_actor_id`, `updated_at`, `updated_by_actor_id`, `archived_at`, `archived_by_actor_id` |

**Decision 1: a rule may map to many workspaces, and a token maps to one.** A minted token is scoped to a single workspace where the rule is enabled. When several workspaces are enabled, the choice is made by the caller during the exchange. The inventory therefore cannot infer a token's workspace from the rule alone.

**Decision 2: keep the last known targeting of archived rules.** The archive operation empties `workspace_id` and `workspace_ids`. If the inventory overwrote its row with the archive response, it would lose those values. It copies them to a separate column before any archive request is sent.